The numbers in Tomás's spreadsheet refuse to reconcile. He broke one day of Claude spending out by Slack channel, added up the rows and got less than the day's overall figure, and his company has several hundred active channels.

One cause is how the legacy Claude Enterprise cost report, `GET /v1/organizations/analytics/cost_report`, fills each time bucket's `results` list. The list is empty when the bucket has no data. It holds a single combined row when `group_by[]` is omitted. With `group_by[]`, it holds one row per group, but only for the bucket's top 100 groups, and no remainder row covers the rest. Tomás gets the full figure by repeating the request without `group_by[]`.

The endpoint requires a Claude Enterprise plan and an API key with the `read:analytics` scope. For new integrations, `GET /v1/organizations/analytics/cost` is the endpoint to use.